`resources.memory_store.access` is a read-only string attribute of the `anthropic_beta_deployment` data source in the Anthropic Terraform provider. It reports the access mode for a memory store mounted into sessions created from the deployment, which is a configured instance of an agent. Two values are available, `read_write` and `read_only`. The default is `read_write`, while `read_only` mounts the store as a read-only filesystem.